**Q: In most tools I use, "archive" just means hide it until I need it again. Same deal for MCP tunnels on Claude Platform? I want one offline during two days of server maintenance.**

No, the word means something stronger here. For MCP tunnels (in research preview), which route traffic to MCP servers in your private network, archiving is permanent. The tunnel stops accepting connections right away and you can't bring it back once maintenance ends. It remains visible under the **Archived** and **All** list filters in the Claude Console, but only as an entry to look at.

Save **Archive** for a tunnel you are finished with for good. For your two-day window, leave the tunnel unarchived. Traffic flows only while the tunnel stack is running inside your network and dialed in with the tunnel token.